Priya writes internal tools for a freight company and has been asked to make their dispatch app post into the team's Zoom chat. She has an empty editor open and wants to know where to begin.

The first step is a choice. The API Selection Guide in the team-chat skill of the Zoom Plugin, a Claude plugin kept at `partner-built/zoom-plugin` in Anthropic's knowledge-work-plugins GitHub repository, explains that Zoom Team Chat offers two distinct APIs for different use cases. The Team Chat API sends messages as an authenticated user, and the Chatbot API sends them as a bot. The guide tells developers to pick the right one before writing code, since each has its own authentication and endpoints. Priya can read it at `skills/team-chat/concepts/api-selection.md` inside the plugin directory.